Faster time-to-market, greater market share, quicker formulation research and the removal of repetitive tasks so that staff could turn to higher-value work were among the wider goals L'Oréal had for generative AI. The technical requirement, reported in the Claude customer case study on L'Oréal, was sophisticated reasoning for complex analytical and financial tasks that involved math, coding and SQL generation. This mattered most for conversational analytics, meaning employees posing natural language questions and getting accurate insights back.